**Q: Checking something: if a supplier blows past the due date, the supplier-quote-request skill doesn't mark them as declined or close things out, right?**

Right. Under the Claude for Manufacturing plugin's supplier-quote-request skill, a supplier that misses the response due date is recorded as `no response`, never `declined`. The tracker shows the computed days past due, and Claude produces a chase draft, a follow-up email for the buyer to send. Chase drafts carry nothing about the other bids.

The sourcing event remains open until the buyer closes it or decides. In the bid comparison, that supplier's bid is reported as missing.